**Fixed or Variable? Sorting the Properties of Agent Skills**

When planning a rollout of Agent Skills, the packages of instructions and optional scripts that Claude loads on demand, it saves effort to separate what stays constant from what has to be checked case by case.

**Constant across models.** Skills are available on every Claude model. Choosing `claude-sonnet-5` for one workload and `claude-opus-4-8` for another does not remove the feature from either.

**Constant across three platforms.** The Claude API, Claude Platform on AWS and Claude Models on Google Cloud (Anthropic managed) share one availability picture: Skills work with the Messages API and with Managed Agents, on all models. Microsoft Foundry has its own, narrower listing, which covers the Messages API on Hosted on Anthropic deployments and excludes the skill version download endpoint.

**Constant across the two applicable endpoints.** Both `/v1/skills` and `/v1/messages` with `skills` fall outside zero data retention (ZDR) and HIPAA eligibility. Anthropic's standard policy governs how Skill data is retained.

**Variable by surface.** The runtime environment is decided by where the Skill is used: claude.ai, the Claude API or Claude Code.

**Variable by settings.** On claude.ai, network access is not a single value. User or admin settings determine whether a Skill has full access, partial access or none. A Skill that fetches weather data could therefore succeed for one claude.ai user and be unable to connect for another whose settings are more restrictive. An author targeting claude.ai should give the Skill a sensible path for the case in which the network is limited or unavailable.